**Fixed five-second sleep on 429: good enough?**

*I hardcoded a pause, then carry on with the next page of Compliance API results.*

Both halves need changing. A 429 Too Many Requests from the Claude Compliance API is retryable, but the wait is given by `retry-after`, in seconds, so use that value in place of your constant. The pagination cursor, which marks your position in the results, must also stay where it was, so that the retry asks for the page that was rate limited. In Python, with `response` from your HTTP client:

```python
if response.status_code == 429:
    time.sleep(float(response.headers["retry-after"]))
    # send the same request again with the same cursor
```